A consultant builds agents for clients with very different setups. One has no AWS account at all, and another has its own servers and would like agents to run there. He needs to know what exists beyond the AWS routes.

Claude Managed Agents, Anthropic's suite of APIs for building and deploying agents at scale, is also available on the native Claude Platform, with Anthropic running the infrastructure. That is an option for the first client.

For the second, Anthropic says customers can run agents in their own environment with self-hosted Claude Managed Agents. That option was in private beta when Anthropic announced Claude Managed Agents for Amazon Bedrock, so the consultant should mention its status. These two choices sit beside the two for AWS customers: Claude Managed Agents for Amazon Bedrock and Claude Managed Agents on Claude Platform on AWS.